**Worked example: a narrow OpenShell policy proposal**

NVIDIA OpenShell's policy advisor guide (`policy_advisor.md`, copied unmodified from OpenShell v0.1.2 into the self-hosted sandboxes example of anthropics/claude-quickstarts) tells a sandboxed agent how to ask for network access after a request is blocked with `policy_denied`. It gives this complete REST-inspected proposal:

```json
{
  "intent_summary": "Allow gh to update repository contents in NVIDIA/OpenShell only.",
  "operations": [
    {
      "addRule": {
        "ruleName": "github_api_repo_contents_write",
        "rule": {
          "name": "github_api_repo_contents_write",
          "endpoints": [
            {
              "host": "api.github.com",
              "port": 443,
              "protocol": "rest",
              "enforcement": "enforce",
              "rules": [
                {
                  "allow": {
                    "method": "PUT",
                    "path": "/repos/NVIDIA/OpenShell/contents/**"
                  }
                }
              ]
            }
          ],
          "binaries": [
            {
              "path": "/usr/bin/gh"
            }
          ]
        }
      }
    }
  ]
}
```

At the top level sit an `intent_summary` string and an `operations` array. Every `addRule` in the array has a `ruleName` and a `rule`, and the rule holds `name`, `endpoints` and `binaries`, with each binary identified by `path`. An endpoint lists `host`, `port`, `protocol`, `enforcement` and a `rules` list whose `allow` entries pair a `method` with a `path`. This proposal lets `/usr/bin/gh` send PUT requests to `api.github.com` on port 443, and only under `/repos/NVIDIA/OpenShell/contents/**`.

The example follows the guide's norms. Its host is exact, whereas wildcard hosts such as `**` or `*.com` are not to be proposed. It names one method instead of using `access: full` to fix a single denied REST request. Its path contains no query string, token, credential or secret value. An agent that is unsure about scope should explain the uncertainty in `intent_summary` and leave the rule narrow.

The gateway's prover, which checks each proposed change, reports `capability_expansion` when a proposal adds a new HTTP method on a (binary, host, port) that already had credentialed reach. PUT is a typical source of that finding, along with POST, PATCH and DELETE. The reviewer sees exactly which method was added and decides whether it belongs to the agent's task.